**Does the Windsor.ai e-commerce plugin handle marketing data too, like Shopping clicks and email results?**

Two skills in Windsor.ai for E-commerce, a plugin in the Claude marketplace, deal with that. The `google-merchant-center` skill analyzes and updates Google Merchant Center products. It covers the product feed and Shopping results such as clicks, impressions and CTR (click-through rate) by product. The `klaviyo` skill analyzes Klaviyo email and SMS performance and manages flows. Campaigns, flows and lists fall under it, along with metrics such as opens, clicks, conversions and revenue. Both skills work through Windsor.ai.